Fact-checkers at a small magazine complain that their prototype assistant forgets the story they were discussing, and that its answers appear with no sign of the steps taken to produce them. The developer wants a web page where a thread keeps its history and the work is visible.

A close starting point is the Chat SDK quickstart for Claude Managed Agents (beta), located at `managed-agents/chat-sdk` in the `anthropics/claude-quickstarts` GitHub repository. It is a runnable research analyst in a browser chat, built with Vercel's Chat SDK.

Its design matches both complaints. Every conversation corresponds to one persistent session, a running agent instance that holds the transcript server-side, so later questions go to the same place as earlier ones. The session streams its reply, and a live feed displays the tool calls as the agent makes them.